The earnings-preview skill in Anthropic's anthropics/financial-services repository includes two cautions about the estimates used in a preview. The first reads "Consensus estimates change — always note the source and date of estimates". The second concerns "whisper numbers", which come from buy-side surveys. According to the skill, these are often more relevant than published consensus. Both points appear in its Important Notes, after the five workflow steps.